**Three kinds of client input, one Managed Agents URL**

An application driving a Claude Managed Agents session (beta `managed-agents-2026-04-01`) over raw HTTP may need to give the agent a message, return the output of a custom tool, or answer a tool call paused for approval. These map to the event types `user.message`, `user.custom_tool_result` and `user.tool_confirmation`. All three travel the same way: inside an `events` array in a JSON body, sent by `POST` to `https://api.anthropic.com/v1/sessions/$SESSION_ID/events`. A body that answers a paused call looks like this:

```json
{
  "events": [
    { "type": "user.tool_confirmation", "tool_use_id": "sevt_abc123", "result": "deny" }
  ]
}
```